**Q: Claude API beta, got `storage_in_use`. Bucket is free now. Why the error?**

The code covers two situations: the bucket is already in use, or it was in use recently. A bucket that nothing uses at this moment can therefore still trigger it. In the Claude API beta reference, `storage_in_use` carries HTTP status 409, and the stated fix is to name a different bucket. If your code inspects the error, the details object is `BetaStorageInUseErrorDetails`, which holds `error_code: "storage_in_use"`. Match on that value, then send the request again with another bucket named in it.